Wrong advice carries substantial risk, and that is the reason Thomson Reuters keeps its quality thresholds extraordinarily high, according to its CTO, Joel Hron. Speaking in Anthropic's case study about the company's adoption of Claude, Hron added, "The partnership with Anthropic has been exceptional—their guidance and support have helped our engineering teams maximize the models."